**When a delivered event was sent**

A remote session transcript from the Claude Compliance API can show when a Slack message was posted, or when an event from a subscribed source was delivered to the session. Both moments share one field and one format, an RFC 3339 time taken from the server's record. If the server did not record a time, the value is null, so code reading it has to allow for that case. The field is `sent_at`, part of an entry's `delivery` object when its `type` is `poll_event`.